**Planning notes: sizing dream batches for an agent team on Claude 4-series models**

*Context.* A documentation agent built on Claude Managed Agents has a cluttered memory store and 90 finished sessions. The team wants to try dreams, the research preview job that reads a store plus past transcripts and produces a reorganized store. It would like to use a Claude 4-series model.

*Model options.* The 4-series models listed as supported for dreams are Claude Opus 4.8, Claude Opus 4.7 and Claude Sonnet 4.6. The team picks Claude Sonnet 4.6.

*Proposal considered.* One dream accepts 1 to 100 sessions, so all 90 would fit in a single request. The team sets this aside. Cost scales roughly linearly with session count and session length, which means a 90-session dream costs about thirty times a three-session dream when the model is the same and transcripts are of similar length. That would be spent before anyone has seen the curation quality.

*Plan adopted.* Follow the recommended order: a small batch first, a review, then growth.

```python
dream = client.beta.dreams.create(
    inputs=[
        {"type": "memory_store", "memory_store_id": store_id},
        {"type": "sessions", "session_ids": [session_a, session_b, session_c]},
    ],
    model="claude-sonnet-4-6",
)
```

This Python SDK call leaves the input store untouched, so a disappointing output can be discarded. A reviewer opens the output store in the Claude Console and checks whether duplicates were merged and stale entries replaced. The batch grows only when the reviewer is satisfied.

*Caveat for estimates.* Count is one of two drivers. Ten very long sessions can outweigh ten short ones, so projections account for transcript length too.